A published input limit on the Claude API can understate how much input an application is able to send, because one category of tokens is left out of the default input tokens per minute (ITPM) count. Content being written to the prompt cache uses up the limit, and so does everything after the last cache breakpoint; those appear as `cache_creation_input_tokens` and `input_tokens`. The exempt category is content served from the cache, which is reported in `cache_read_input_tokens`.